**Revising work from another chat in Claude Desktop on 3P**

Suppose a slide deck or an interactive page was produced in one task and the user wants it changed from a Chat conversation. Claude Desktop on third-party (3P) supports this from version 20.3155.0, which lets Claude list, read and alter such items when other chats and tasks created them on the same device. The interactive pages are called live artifacts, and Chat can create new ones. Creating designs and slide decks in Chat requires turning on Design and Slides.